# Decision guide: can your organization use smart reports, and should it?

Smart reports analyze a team's use of Claude and cover four things: the work being done, its cost at list price, the friction in sessions, and recurring patterns that could become shared skills. Four questions settle whether the feature fits.

**Is the organization on a Claude Enterprise plan?** Smart reports are offered on Claude Enterprise plans. An eligible organization still has to turn them on in its settings, because they start out off.

**Does the organization have one of the excluded configurations?** A Claude Enterprise organization can't use smart reports if it uses any of the following:
- customer-managed encryption keys (CMEK);
- a HIPAA configuration;
- a hybrid deployment that runs inference on the organization's own cloud provider.

Any one of the three rules the feature out.

**Does the organization use zero data retention for Claude Code?** This case narrows smart reports without blocking them. Reports cover chat and Claude Cowork, and Claude Code is left out. If your main question concerns Claude Code usage, a smart report won't answer it under this arrangement, although questions about chat and Cowork remain in reach.

**What will the findings be used for?** Understanding how Claude has been adopted and planning future investment in Claude are the intended uses. Evaluating an individual's performance or making an employment decision is outside what smart reports are designed for, and they should not be used for either.